A crossword-app studio keeps its plugins in a private repository, so a developer base64-encodes the zipped folder into a JSON body and posts it for a Claude Enterprise dry run. The reply is `400`.

The Plugins API's `POST /v1/organizations/plugin_marketplaces/validate_archive` expects `multipart/form-data` with exactly one part. That part is named `archive` and is sent as a file part with a file name; any other form field is rejected. With the Python SDK, pass a file opened in binary mode:

```python
client = anthropic.Anthropic()

with open("marketplace.zip", "rb") as archive:
    report = client.organization.plugin_marketplaces.validate_archive(archive=archive)
```

The `.zip` holds the marketplace directory, is at most 32 MB (a larger one returns `413`), and uses only DEFLATE or STORE compression. Its contents can sit at the root or inside one wrapping folder, which is the layout that a Git host's download produces.